**I'm new to MCP. I thought tasks let a server stream partial analysis back while it keeps working. Is that what SEP-1686 defined?**

That's a misreading. The task model in SEP-1686, the Model Context Protocol (MCP) proposal created 2025-10-20, returns results only upon completion. Intermediate results were listed as a possible future extension. The examples given were streaming analysis results as they become available, reporting completed phases of multi-step operations, and providing preview data while full processing continues. The idea was for a server to send multiple result notifications or response messages tied to the same task ID over the task's lifecycle. SEP-1686 records the experimental feature from the `2025-11-25` specification, and the current specification is the authority on what exists today.